Song requests reach a community radio station by text message, and the station's developer is comparing Claude Opus 5, Claude Haiku 5.5 and Claude Sonnet 5.5 at pulling out artist and title. He measured that `low` effort was still too slow, so he wants all three to answer without reasoning first. His test harness sends one shared setting to every model.

A single setting can't cover them. On the Messages API, `thinking.type` turns off thinking, and the accepted value depends on the model: Claude Sonnet 5.5 takes `between_tools`, while Claude Opus 5 and Claude Haiku 5.5 take `disabled`.

```python
thinking_off = {
    "claude-opus-5": {"type": "disabled"},
    "claude-haiku-5-5": {"type": "disabled"},
    "claude-sonnet-5-5": {"type": "between_tools"},
}
```

All three models allow it only at `high` effort or lower. With `between_tools`, Claude Sonnet 5.5 skips up-front thinking, though progress updates still arrive as thinking blocks. A request with no tools returns only text.